`Nobody can read this process's stdout anymore` is logged by a Claude Code self-hosted runner when whatever was reading its stdout is gone. The runner stops writing to stdout for the rest of its run and keeps running. As long as stderr is still open, this line and the later status lines, `[runner:fatal]` lines included, go to stderr, so read them there. Self-hosted environments are in public beta on Team and Enterprise plans.